**Q: One session per container on Claude Code self-hosted runners. Which flags?**

Use these two settings for each runner process:

```
--capacity 1
--drain-grace-sec 0
```

The `0` for `--drain-grace-sec` is already the default, so the thing to watch is that nobody raises it. Flags alone aren't enough: start every runner, the process that executes Claude Code cloud sessions in your network, in a fresh container or VM that is destroyed when the process exits. If you set a higher capacity, or a positive drain grace, a single container serves multiple sessions from the same locked owner. This applies to self-hosted environments, which are in public beta on Team and Enterprise plans.